For a person reading the result of an MCP tool, the output should leave out verbose metadata, turn timestamps into a readable form, and give display names followed by IDs in parentheses. Headers, lists and other formatting make the text clearer. The mcp-builder skill's MCP server best practices reference, in Anthropic's anthropics/skills GitHub repository, assigns these traits to the Markdown format, `response_format="markdown"`, which it describes as typically the default and pairs with a JSON format for programmatic use.